Element charts with gap detection come in two forms in Anthropic's Litigation Counsel Plugin: a patent claim chart for infringement, invalidity or review, and a civil element chart covering any cause of action or defense. Both are built or reviewed with `/litigation-legal:claim-chart`. For a chronology drawn from declared document sources plus uploads, with significance tagged according to the matter theory, counsel build or update it using `/litigation-legal:chronology [slug]`.